Dr. Okafor has to give a conference talk the morning after she lands. Two flights cost about the same, and she cares most about which one is likely to leave on time and actually operate.

The LetsFG plugin for Claude checks a flight's history as part of its search. It looks at two things: the flight's on-time record over its last 14 departures, and how often that flight is cancelled. This check is one of the steps LetsFG runs after the user asks Claude for a flight in plain words, alongside searching fares and pricing the full trip. For Dr. Okafor, the recent punctuality and cancellation record gives her a basis for choosing between two similarly priced options.